# Code review: a Claude Code deep link in a GitHub wiki runbook

The change adds a step to an incident runbook on a GitHub wiki. It uses a Claude Code deep link, a `claude-cli://` URL that opens a terminal session with a prompt pre-filled:

```markdown
2. [Open Claude Code in the gateway repo](claude-cli://open?repo=acme/web-gateway&q=5xx%20rate%20is%20elevated%20on%20web-gateway.%20Check%20recent%20deploys%2C%20error%20logs%20from%20the%20last%2030%20minutes%2C%20and%20open%20incidents%20in%20Linear.)
```

**Blocking: this will not be clickable.** Some Markdown renderers allow only `http` and `https` links and strip every other scheme. GitHub does so in READMEs, issues, pull requests, and wikis. The step will render as the words "Open Claude Code in the gateway repo", with no link and the URL removed. Put the URL in a code block so that readers can see it and paste it into their browser's address bar.

**Add a prerequisite for `repo`.** The `repo` parameter resolves only to clones that Claude Code has already seen. An engineer who has never run `claude` in their `web-gateway` clone will land in their home directory. Tell readers to run `claude` inside the clone once so that Claude Code records its path. The alternative is to switch the link to the `cwd` parameter with an absolute path.

**Suggestion: shorten the URL.** A long runbook prompt can be stored in the repository as a Claude Code skill, invoked as a `/skill`, so that `q` only has to name it.

Revised step, keeping a short prompt inline:

````markdown
2. Paste this into your browser's address bar:

```text
claude-cli://open?repo=acme/web-gateway&q=check%20recent%20deploys
```
````